A change-management consultant is helping a retailer's software department adopt new working habits around AI. She has to decide how much to dictate from the top and how much to leave to each small group.

The Claude Code team split that decision, according to Fiona Fung, Director of Engineering for Claude Code and Claude Cowork, who spoke at Code w/ Claude SF 2026. Some aspects of its new norms were mandated as team principles: dogfooding the product, keeping the team flat, and killing processes that no longer work. Others were left for small sub-teams, called pods, to figure out on their own. Within those few rules, Fung said, each pod had a lot of agency. A pod could adapt how it used Claude to do triage, how it ran planning rituals or standups, and which workflows got "Claudified" first.